**Q: I assumed a local scheduled task in Claude Code Desktop would run overnight with my laptop asleep. It didn't. Is that because I closed the session?**

The closed session wasn't the cause. A local scheduled task needs no open session, and it persists across restarts. What it does need is for the Desktop app to be open and the computer to be awake, because it runs on your machine. That is also what gives it direct access to your files and tools.

For overnight work on a laptop that sleeps, use a Claude Code cloud scheduled task. A cloud task runs even when your computer is off, and it can also start on API calls or GitHub events.